A company reselling a Claude-based workplace assistant has begun building an internal form to vet which clients qualify to have safety data kept in a bucket outside Anthropic. Then the account lead forwards a message from Anthropic saying that this company's customers apply directly.

That message changes the route for Enterprise Frontier Safeguards (EFS), which is in beta for customer traffic on Claude Platform. Ordinarily, where eligibility is required, the company would check each customer and mark that customer's user profile, the API record that identifies the customer's requests, as eligible. Once Anthropic has said that customers apply directly, the company does neither: no check and no mark.

Storage changes too. On this route every customer holds its own bucket and key, so the company should plan for customer-held storage for each client.